**Stripping thinking blocks to recover from the history-editing 400**

Stripping thinking blocks is one recovery for the Claude API's "bound to a different conversation" 400, which models such as Claude Opus 5.6 return when the system prompt, tools or an earlier message changed after a thinking block was produced. The error names the block by its position, `messages.N.content.M`. Remove that block and every thinking block after it, then retry once. A wider rule applies when the history holds `role: "system"` messages or two same-role messages in a row: in either case, every thinking block must be removed.